**Browser use tool support in Claude Sonnet 5**

The browser use tool serves tasks carried out inside webpages, and Claude Sonnet 5 supports it. Its identifier is `browser_toolset_20260801`. The tool is offered in addition to computer use, which Claude Sonnet 5 supports under different names: the `computer_toolset_20260801` toolset and the `computer_20251124` tool version.